Creating an upload link and submitting, listing or sharing a project are the actions named by four tools of a video-clipping plugin in the Claude marketplace:

```
opusclip_create_upload_link
opusclip_submit_project
opusclip_list_projects
opusclip_share_project
```

These upload and project tools belong to OpusClip, the plugin to which a user submits a video file or YouTube URL for AI clipping.